A curator adding a museum-collection catalog's connector in Claude reaches the catalog's page that asks whether Claude may access her account, and she says no. The server shows her a login form, which makes little sense for someone who just signed in.

The developer mixed up two cases in connector sign-up, part of the beta service for signing in with Claude. That page is the permission screen. A decline there is answered directly: redirect to the `redirect_uri` from Claude's authorization request, with Claude's `state` and `error=access_denied`.

The login page belongs to the other case, earlier in the flow. Your server sends a sign-in request to `auth.claude.com` to ask who the person is. If that request returns `access_denied`, keep Claude's request and show your login page with a way to cancel. The `error=access_denied` redirect follows only if the person cancels.